**My chat UI renders only text blocks, and with `claude-opus-5-5` it just sits there blank while tools run. Is Claude really saying nothing between calls?**

It may well be writing notes that your app can't see. Progress updates, Claude's short notes between tool calls, arrive as thinking blocks, and by default those blocks are empty. An app that shows only text blocks therefore looks silent.

On the Messages API, set `thinking.display` to `"updates"` and send the `thinking-display-updates-2026-08-18` beta, which this beta setting requires. That value fills in the progress updates and leaves the reasoning blocks empty. Then change the UI to render any thinking block that has text, and users get the notes with no reasoning on screen.